**A reminder that only some teammates see**

Jonas added a short note above the box where Claude Code asks permission to run a tool. It appears in his terminal, but a teammate on the Desktop app reports seeing nothing.

His mod (a Claude Code plugin with hooks) draws at `Ask`, the area above a tool's permission prompt. `Ask` is a render site, meaning an interface extension point that arrives as `e.component` in a `ui.render` hook. It renders only in the Terminal and requires Claude Code v2.1.333 or later, so a terminal user on an older version would miss the note too.

Several other sites are limited to a single app. `Placed`, `ToolProgress`, `TurnDuration`, and `InfoNotice` render only in the Terminal. `Backdrop` goes the other way and renders only on Desktop. To reach his teammate, Jonas needs a site that Desktop renders, such as `AbovePrompt`.